Sometimes the instruction after a failed activation is to create new External Storage, and then the newly created one is what you activate. This applies to Google Cloud Storage buckets set up as customer-owned storage through the Admin API (Enterprise Frontier Safeguards, beta). Otherwise, act on every `message` in `failed_checks`, wait 10 minutes whenever you've applied the setup again, and resend the activate request. The error that starts this process has the code `storage_verification_failed`.